Reaching 300k output tokens takes three things together. The request must go through the Message Batches API. The model must be Claude Opus 5.5, Claude Opus 5, Claude Opus 4.8, Claude Opus 4.7, Claude Opus 4.6, Claude Sonnet 5.5, Claude Sonnet 5, Claude Sonnet 4.6 or Claude Haiku 5.5, a set that leaves out Claude Haiku 4.5. The request must also carry a beta header, `output-300k-2026-03-24`.